Yuki has just added a callback address for terminal logins at her company's identity provider. She would like proof that it works before a hundred developers try it on Monday.

Her organization uses in-app Workforce Identity sign-in, set as **Vertex AI** with **Workforce Identity** on the Enterprise Admin Console's **Connection** page. The redirect URI registration for the terminal can be confirmed once sign-in from Claude Code is turned on. Yuki asks one developer who has Claude Code 2.1.345 or later to run this command in Claude Code and sign in at the identity provider:

```
/login
```

The developer then runs:

```
/status
```

When the registration is right, the **Google Cloud sign-in** row shows `signed in`. The tester's version matters, because Claude Code before 2.1.345 relies on the developer's own Google Cloud credentials.